**Q: New to this. Where are the setup steps and known pitfalls for the Slack bridge in anthropics/claude-quickstarts written down?**

Look at `skill.md` in the Slack × Claude Managed Agents quickstart (`managed-agents/slack`). It holds the ordered setup checklist, a debugging table and the known gotchas, which the quickstart's CLAUDE.md lists as:

- scope vs event-subscription
- `xoxb` vs `xapp`
- workspace-scoped webhooks
- retrieve-then-filter

You don't have to work through it alone. The CLAUDE.md tells Claude to read `./skill.md` and walk you through it step by step whenever you ask to set up the bridge, get it working or debug it.